An education company wants Claude to build sample spreadsheets and check web links for course material. Its servers have no monitors attached, and the engineer isn't sure how a machine without a screen can produce screenshots or accept mouse clicks.

The computing environment for Claude's computer use tool (`computer_toolset_20260801`) handles this with a virtual display: an X11 display server using Xvfb. It renders the desktop that Claude receives as screenshots and controls with mouse and keyboard actions.

What appears on that display is a lightweight desktop environment running on Linux, made of the Mutter window manager and the Tint2 panel. It gives Claude a consistent graphical interface. Preinstalled Linux applications complete the setup, including Firefox, LibreOffice, text editors, and file managers. For this company, LibreOffice covers the spreadsheets, Firefox covers the links, and a file manager lets Claude work with saved files.